The MultiVI troubleshooting table in the bio-research plugin's scvi-tools skill has entries for having too few features and for having too large a matrix. Poor clustering is attributed to too few features, and the fix is to increase `n_top_genes` or the number of top peaks. A memory error is attributed to a large ATAC matrix, and the fix is to reduce the peak count and use sparse matrices.